Nobody at a museum ticketing company has yet decided which cloud to commit to, but the developer must start now on an agent that posts group bookings into tour operators' web dashboards. Her workaround so far is a config file with a different model guessed for each cloud.

The agent belongs on the browser and computer use SDK toolsets, beta classes in the Python and TypeScript SDKs that work through the Messages API. Their model support differs by platform, but six models are listed everywhere: Claude Opus 5.5, Claude Opus 5, Claude Opus 4.8, Claude Sonnet 5.5, Claude Sonnet 5 and Claude Haiku 5.5.

"Everywhere" covers the Claude API, both Claude Models on Google Cloud offerings (Anthropic managed and Google managed), Amazon Bedrock, Claude Platform on AWS, and Microsoft Foundry hosted on either Anthropic or Azure. Picking one of the six keeps the choice open. Claude Opus 5.6 would rule out Bedrock and Azure-hosted Foundry.